**Missing inference headers or unexpected attribution after updating**

Custom inference headers no longer being sent, end-user attribution being on, or a device-managed `bootstrapUrl` (machine policy only, on Windows) being trusted without a per-user question could each trace to a stale key in a third-party (3P) Claude Desktop configuration. The breaking v2.37337.1 release of 2026-10-13 dropped `inferenceGatewayHeaders`, `enduserAttribution`, and `trustBootstrapLocalExec`. Their successors are `inferenceCustomHeaders`, `endUserAttribution`, and `trustBootstrapDelivery`. One exception applies: because the Windows registry ignores case in names, the old attribution spelling keeps working there.